Every Sunday, a city-council tracker turns meeting minutes into plain-language briefs using Claude Sonnet 4.6, submitted together and collected hours later. The developer has postponed an upgrade on the assumption that newer versions cost more.

In the Message Batches API, which processes many Messages requests asynchronously at half the standard price, the assumption is wrong for this family. Claude Sonnet 5.6, Claude Sonnet 5.5 and Claude Sonnet 5 each cost $1 / MTok input and $5 / MTok output, where MTok is one million tokens. Claude Sonnet 4.6 costs $1.50 / MTok input and $7.50 / MTok output.

For 10 million input tokens and 2 million output tokens, the batch bill is $30 on Claude Sonnet 4.6 and $20 on any of the three newer models. The choice is made through `model` in each request's `params`.